The opening of the ai-governance-legal cold-start interview, the setup conversation for this plugin in Anthropic's claude-for-legal repository, warns the user that documents will be requested. It names three kinds: the AI or acceptable use policy, a prior impact assessment if the user has one, and the key vendor AI agreements. The script gives its reason in one line addressed to the user: "I'll learn more from those than from anything you tell me."